Restyling an artifact in Anthropic's brand does not have to discard its existing structure, since text hierarchy and formatting are preserved during the process. The color given to text is not fixed either; it is selected based on the background. Both behaviors are text styling features of the brand-guidelines skill, titled "Anthropic Brand Styling", which is kept in the anthropics/skills repository.